An organization can have its data security tools check the Microsoft Purview sensitivity label on an attached file without sending them the file. This works because Claude Enterprise treats sending file content as its own setting, apart from inference hook file checks. Customers who already use inference hooks, the connection between Claude and those tools, start with file checks turned off by default.